`handle_item()` receives five keyword arguments in Anthropic's Python webhook sample for self-hosted Claude Managed Agents workers (beta). Three come from `work`, the claimed work item: `work.id` fills `work_id`, `work.data.id` fills `session_id`, and `work.secret` fills `work_secret`. The other two are the environment ID and environment key. The method is called on a worker created with `workdir="/workspace"`, and the call is awaited.

```python
await client.beta.environments.work.worker(workdir="/workspace").handle_item(
    work_id=work.id,
    environment_id=environment_id,
    session_id=work.data.id,
    environment_key=environment_key,
    work_secret=work.secret,
)
```